# Troubleshooting: empty fields on Centralized Management compliance activities

These entries concern activities from `GET /v1/compliance/activities` in the Claude Compliance API. Several optional fields on the Centralized Management types are empty under known conditions.

**Symptom: `set_changed_at` is missing on a `parent_organization_centralized_management_organization_updated` activity.**
Check whether the activity is a reminder. The field is an optional date-time naming the version of the proposed administrators that an approval, withdrawal or inclusion applied to, and reminders do not have it.

**Symptom: the same activity type has no `target_organization_uuid`.**
The event may predate the field, since events recorded before it existed do not set it. For those, read `target_organization_id`, a value like "org_01HX...". That field is deprecated, so wherever the UUID is present it is the one to use for the organization whose approval changed.

**Symptom: `nominee_role` is empty on a `parent_organization_centralized_management_setup_updated` activity.**
Look at `action`. The role an administrator is proposed for (`admin`, `owner` or `unspecified`) accompanies `nominee_added` and `nominee_role_changed`. A `nominee_removed` event is not among them.

**Symptom: `nominee_account_id` is empty on a setup activity.**
This field, with values such as "user_01HX...", applies to three actions: `nominee_added`, `nominee_removed` and `nominee_role_changed`. It names the administrator who was added, removed or given a different proposed role. An action outside those three, such as `started`, is not listed as having one.

**Symptom: `nominated_via_organization_uuid` is empty on a setup activity.**
Two causes are worth checking. The field holds the UUID of the organization through which an administrator was proposed, which applies to `nominee_added`. It is also unset on events older than the field itself. In the second case try the deprecated `nominated_via_organization_id`, bearing in mind that it is optional and nullable too.